Lina Ochman, Head of U.S. SMB at Anthropic, wrote in a September 10, 2026 article that most AI tools and training are built for large companies and venture-backed startups. Small businesses, she noted, generate 44% of U.S. GDP and employ close to half the private-sector workforce. She said that because Anthropic is a public benefit corporation, part of its job is helping frontier AI reach small businesses and entrepreneurs on the same timeline it reaches the Fortune 500.